**The `container` skills list: custom plus `xlsx`**

The `container` parameter of `client.beta.messages.create` in the Anthropic Python SDK accepts a `skills` list, and one list can mix skill types. The Claude Cookbook notebook "Building custom Skills for Claude" (October 15, 2025) puts two entries in it: an uploaded custom skill with `"type": "custom"`, and Anthropic's pre-built Excel skill with `"type": "anthropic"` and `"skill_id": "xlsx"`. Together they let Claude apply the custom financial modeling skill and deliver an Excel file in a single beta request. Here `modeling_skill_id` is the ID returned when the custom skill was uploaded.

```python
container={
    "skills": [
        {"type": "custom", "skill_id": modeling_skill_id, "version": "latest"},
        {"type": "anthropic", "skill_id": "xlsx", "version": "latest"},
    ]
}
```